**Q: When Claude decides to call a tool, is the response nothing but the tool call? I'm trying to picture what comes back once thinking is turned on too.**

One response can mix several kinds of content block. With Claude Sonnet 5.5, adaptive thinking and tools, `response.content` in the Anthropic Python SDK is an ordered list. In a Claude Cookbook example, the initial response had the stop reason `tool_use` and four blocks:

1. `thinking`: summarized reasoning that London weather and outdoor tech news could be fetched at once.
2. `text`: a message telling the user that Claude would run both checks.
3. `tool_use`: a call to `weather` with `{'location': 'London'}`.
4. `tool_use`: a call to `news` with `{'topic': 'outdoor tech'}`.

When you send the tool results, pass that assistant turn back exactly as received, with all of its blocks in their original order.